**Why a Slack thread with Claude keeps asking for your attention**

Asking Claude for something in Slack is cheap, about one sentence of typing. Finishing the exchange is the expensive part, because someone must read what came back, decide if it is correct and answer. When the request never said what finished looks like, that expense has no limit: Claude can't call the work complete and the person who asked keeps returning to look. Claude Tag users prevent this by giving each task a definition of done, meaning a stated condition that marks the end of the work.